The C3 Framework is treated by the social studies reference of the `k12-lesson-plan-creation` skill (anthropics/k12-teacher-skills) as "an *inquiry design* framework, not a standards document." Claude is told to use it for instructional design: the inquiry arc, sourcing, argumentation and civic action. A lesson's content scope and its verbatim standard must come from the state standard. Two prohibitions follow: never substitute a C3 dimension or indicator for the standard, and never fall back to C3 when a state standard is unavailable.